A podcast-production company locks down the sandboxes on its self-hosted Claude Managed Agents server so that they reach almost nothing on the internet. The show-notes agent still quotes a guest's personal blog, and the engineer suspects a hole in the firewall.

There is no hole. The `web_search` and `web_fetch` tools run outside the sandboxes: the inference provider carries out each search and each fetch, so a sandbox's network rules don't apply to them.

To control which sites those tools can read, the engineer uses the agent's own web search and web fetch restrictions, or a server-wide setting such as `web_tools.allowed_domains` or `web_tools.blocked_domains`, followed by applying the change. The two lists can't be combined. Neither list limits search queries, which still go to the search service that the inference provider uses.